Standard, one of Anthropic's three service tiers (a legacy Claude API feature), is the default for every API request. It fits everyday use cases at both stages of their life, piloting and scaling. The limitation is availability: the API prioritizes a Standard request alongside all other requests, so availability is best-effort. Priority Tier, by contrast, is prioritized over other requests but requires an existing capacity commitment.